An intensive coding sprint in Claude Code that runs past a Pro subscription's limits can continue by moving to a Claude Console account and buying API usage credits. A Pro user who wants to stay on the plan after the five-hour session limit or the weekly limit can turn on usage credits instead, or simply wait for the reset. When running out is a regular event and larger repositories demand more capacity, the option to consider is an upgrade to the Max plan.